# Practice problems: deleting projects with the Compliance API

Assume a Claude Enterprise organization and a Compliance Access Key with `read:compliance_user_data` and `delete:compliance_user_data`. Project deletes are permanent.

**Problem 1.** A classic project (one that bundles chats) cannot be deleted because chats are attached. You try listing chats with only `project_ids[]`. What is missing?

*Solution.* That filter needs one or more `user_ids[]` values, taken from List organization users:

```bash
curl --fail-with-body -sS -G \
  "https://api.anthropic.com/v1/compliance/apps/chats" \
  --data-urlencode "user_ids[]=$USER_ID" \
  --data-urlencode "project_ids[]=$PROJECT_ID" \
  -H "x-api-key: $ANTHROPIC_COMPLIANCE_ACCESS_KEY" \
  -H "anthropic-version: 2026-10-21"
```

Send `DELETE /v1/compliance/apps/chats/{claude_chat_id}` for each chat, or move it out of the project in claude.ai, then retry the project delete.

**Problem 2.** A project in the new projects experience (`is_coordinated` is `true`) has a session running. What does a successful Delete project do?

*Solution.* The session stops. The project, its remote sessions, its attachments, and Claude's memory for it are deleted. The API ceases to return them and the stored content is then erased, though some content can remain.

**Problem 3.** Three such deletes fail with 403, 409, and a timeout. Classify them.

*Solution.* The 403 indicates a refusal by organization settings. The 409 indicates sessions that block the delete. The timeout, like a 429 or 5xx, is a partial-delete-and-retry case.

**Problem 4.** Your last delete call timed out, and Get project details now returns 404. Is the project gone?

*Solution.* Usually, provided a read such as List projects returned it just before the delete. Any other 404, or a 403, is inconclusive, while a returned project means it still exists. Run the check with a read-scoped key covering the project's organization. A 200 from the delete itself would have confirmed the removal.